**Q: So for wealth and asset managers, the idea is that Claude produces the documents while the portfolio manager keeps the judgment calls?**

That matches how Anthropic's guide "Claude for the financial industry" frames it. Portfolio managers and client-facing teams need to turn positions, performance and research into material a client can read, and Claude handles the document production so the manager can spend time on judgment calls. Anthropic says this can enable higher AUM (assets under management) per advisor, reduced reporting time and lower recon (reconciliation) error rates.

The illustrative use cases are portfolio reporting and investment committee memos, LBO (leveraged buyout) model build and review, performance decks, and month-end close and reconciliation support.